Anthropic's Terraform provider turned some arguments and attributes into objects in the release reported on December 15, 2026. This breaking change shows up in two ways. The loud failure happens when one of them is set as a string, which stops `terraform plan`. The silent failure happens when one is compared with a string: no error appears, and Terraform can change, destroy, or create resources. The provider's changelog at https://github.com/anthropics/terraform-provider-anthropic/blob/main/CHANGELOG.md has the full list and the steps.